For imaging, Anthropic's clinical-trial-protocol skill has Section 8.2 of the protocol specify the modality (CT, MRI, PET, X-ray or ultrasound) and the anatomical coverage, such as chest/abdomen/pelvis or brain. The protocol also sets acquisition parameters, including contrast versus non-contrast and slice thickness, and names the assessment criteria: RECIST v1.1, modified RECIST or WHO criteria. Central imaging review is described if applicable, and images are stored in PACS in DICOM format.